**Q: New to Claude Code plugins. What can go in `commands` in the manifest, and what will people type to run one?**

The `commands` field in `.claude-plugin/plugin.json` accepts three shapes: one path, an array of paths, or an object map. A path points to either a flat `.md` command file or a directory.

With the object map, you choose the command names yourself: each key becomes the part that follows the plugin prefix.

```json
{
  "name": "deploy-tools",
  "commands": {
    "about": { "content": "Explain what this plugin provides." }
  }
}
```

Because the plugin is named `deploy-tools` and the key is `"about"`, users run this command as `/deploy-tools:about`.